The Atlassian plugin in the Claude Marketplace connects Claude to Jira, Confluence, Bitbucket, Loom and other Atlassian apps. It can search those apps, read from them and update them. The plugin works with the user's existing Atlassian permissions. Atlassian is one of the ten plugins that the marketplace lists as "Most popular."